An electric utility gave its meter-data cleanup agent access to a stronger Claude model for hard cases. A month later, accuracy is flat.

The first number to pull is the consult rate: how often the executor, the model running the loop, calls the advisor tool (beta). An advisor helps only when consulted. In Anthropic's measurements, just one pairing consulted often: Claude Opus 5.5 at `high` with a Claude Fable 5.1 advisor on an internal agentic-coding benchmark, about 1.4 times per attempt, with 4% of attempts receiving no advice. Claude Haiku 5.5 and Claude Sonnet 5.5 consulted a Claude Opus 5.5 advisor on none of 198 GPQA Diamond questions, with no system prompt asking them to. Claude Opus 5.5 at `low` consulted Claude Fable 5.1 on 1 of 300 Chartography tasks. Those pairings scored within run-to-run noise of the executor alone, or lower.